If your application calls a model released earlier than Claude 4.6 in the version sequence, look at its ID string before you point it at Claude Models on Google Cloud (Anthropic managed). IDs carried over from Claude Models on Google Cloud (Google managed) join the snapshot date with `@`, and the Anthropic managed offering writes a hyphen in that position. A configuration value of `claude-haiku-4-5@20251001` therefore gets rewritten as `claude-haiku-4-5-20251001`.